A verified organization comparing Claude Fable 5.1 with its Mythos counterpart finds the same model, priced the same per token and with the same limits, capabilities and API behavior, apart from edited history: the history-editing check is on by default on the Claude API, Vertex and Foundry. Claude Platform on AWS does not carry the counterpart. For new work, `claude-mythos-5-2` (with access) or else `claude-fable-5-2` is preferred over this counterpart, Claude Mythos 5.1 (`claude-mythos-5-1`).